**I was under the impression that Claude's Code Execution tool always starts from a blank slate and can only work with text in the prompt. Wrong?**

Wrong on both counts. The Code Execution tool on Claude Platform supports file upload, so your input isn't limited to what you paste into a prompt. A file of sales figures, for example, can be uploaded. The tool also supports container reuse. The container is the environment where the code runs, and reuse means that you can use an existing one again. When you plan an integration, cover four areas: setting up the tool, uploading files, reusing containers, and handling the response.